# Giving Claude Code reference material for Claude API work

Sunita is writing a support bot on the Claude API and keeps pasting reference snippets into Claude Code so that it has something to work from.

Claude Code bundles a skill for this. Running `/claude-api` loads Claude API and Managed Agents reference material for her project's language, which replaces the manual pasting:

```
/claude-api
```

The skill also takes an optional subcommand. The full set is `migrate`, `upgrade`, `api-version`, `managed-agents-onboard`, `managed-agents-secure`, `prompt-audit`, `harness-audit`, `cost-optimize`, `latency-optimize`, `build-eval`, `hillclimb`, and `preserved-thinking-migration`. She writes the subcommand directly after the skill name:

```
/claude-api prompt-audit
```

The subcommands have their own Claude Code version requirements, so Sunita checks that her installed version supports one before relying on it. Like any Claude Code command, `/claude-api` is recognized only at the start of a message.